Comparing two weeks of usage, an engineer at a podcast hosting company notices more input tokens per request and more requests overall, although the agent's prompt and custom tools never changed. The one difference is this Python setting, added so that hosts could chat during slow transcriptions:

```python
session = client.beta.sessions.create(
    agent=agent.id,
    environment_id=environment.id,
    async_tools={"type": "enabled"},
)
```

Async tools in Claude Managed Agents (beta, header `managed-agents-2026-04-01`) can account for both changes. The agent makes its tool calls from short scripts, and it uses two tools that the server provides, one to start scripts and one to wait. Their definitions count toward the input tokens of each model request. In addition, each time a script gives output, the agent can read it in a new model request. To limit the cost, the engineer sets a session budget in the create request, because one can't be added later.